**Q: Need less thinking from Claude Sonnet 5.5 in my coding agent. Prompt or parameter?**

Parameter. A system prompt line asking Claude Sonnet 5.5 to think less doesn't reliably shrink its thinking, while lowering the effort level does, because effort is the main control over how much the model thinks.

Check what the lower level does to your agent's behavior. At `low`, Claude Sonnet 5.5 keeps its thinking short and can skip verifying a change it made. At both `low` and `medium`, on long agentic tasks, it's more likely to stop and check in with the user before the work is finished. Weigh those effects against the thinking you save.